**Q: After resetting Claude Desktop on 3P, a developer's Code session transcripts were still on disk. Where are they, and is it safe to just delete the folder?**

Code session transcripts from Claude Desktop on third-party (3P) are stored in `~/.claude/projects/`, and the reset steps don't remove them, so they stay until you delete them separately. Be careful with deleting the whole folder, though. Claude Code in the terminal and standard Claude Desktop write their transcripts to the same `~/.claude/projects/` folder, and deleting it removes those transcripts too. If the developer uses either of those on the same machine, check with them before you delete the folder.